A figure shared by two skills that measure different things, a recurring schedule that was never really created, and clock times thrown off by hours through time-zone confusion are the three ways a chained command goes wrong at its seams, the points where steps meet. That ranking, with the mismatched number biting first and the time errors third, comes from `shared/chain-seams.md`, a guide in Anthropic's Small Business plugin.